"Access on linked accounts" is the part of the Cyber Verification Program (CVP) page in Anthropic's Verification Portal where an approved participant turns on a tier. It is used for Claude Platform on AWS, Claude Platform on Google Cloud, Microsoft Foundry, and third-party platforms. Open the CVP page in the portal and turn on the tier there; for a third-party platform, turn it on for that platform. Additional AWS, Google Cloud, or Azure accounts are linked through the Verification Portal.